**Breaking out usage by a Project tag such as a cost code**

To see token usage per cost code tagged on claude.ai Projects, group by that tag:

```
GET /v1/organizations/analytics/usage?starting_at=2026-03-01T00:00:00Z&ending_at=2026-03-02T00:00:00Z&group_by[]=tags.claude_project[cost_code]
```

Tags have their own allowance of 5, separate from the 5-dimension cap and shared between `tags.claude_project[<key>]` and `tags.claude_apps[<key>]`. That allowance drops to a single tag when `time_bucket_width` is "1h" or "1m". Both forms go in the `group_by[]` parameter of Get Token Usage By Dimension, a beta Claude API endpoint, which rejects tag grouping with a 400 for parent organization keys and organizations unable to use the tags.